**I leave Claude Code running overnight with nobody watching, and it gives up after a string of `529` errors. How do I make it more patient?**

Turn on the retry watchdog, which exists for unattended sessions, by setting `CLAUDE_CODE_RETRY_WATCHDOG` to `1`:

```bash
export CLAUDE_CODE_RETRY_WATCHDOG=1
claude
```

Claude Code then continues retrying capacity errors, meaning `429` and `529` responses, beyond the number set by `CLAUDE_CODE_MAX_RETRIES`.

Don't treat it as a promise that the run will survive everything. Spend limits can end the retries, and so can running out of usage credits. The variable requires Claude Code v2.1.186 or later.